Counsel without an entity list at hand can still get a starter entity table from Anthropic's corporate-legal plugin by answering a set of questions. These cover the count of active legal entities, the main jurisdictions, the registered agent, the tracking method (an entity management system or a spreadsheet) and the cap table tool. Further questions concern ownership of annual reports, foreign qualifications and registered agent renewals, the governance cadence of subsidiaries, and intercompany services agreements, IP licenses and loans. Claude asks them only when nothing was uploaded, within the Entity Management module of the cold-start-interview skill.